Opening times are the top question in an escape-room venue's chat, and the developer doubts that something so simple deserves a sample dialogue in the prompt.

Anthropic's customer support agent guide for Claude gives it one. Static context is the fixed company text in the prompt, and for the fictional Acme Insurance it lists business hours of Monday to Friday, 9 AM to 5 PM EST. The second sample in the Python `EXAMPLES` string repeats those hours and ends by offering further help:

```text
<example 2>
H: Hi, what are your business hours?

A: Our business hours are Monday to Friday, 9 AM to 5 PM EST.
If you have any questions or need assistance, feel free to reach out during those times.
How else can I assist you today?
</example 2>
```

The sample demonstrates two things: answering from facts already in the prompt, and keeping the conversation open. The venue's developer writes the same exchange using the hours from its own static context.